**Q: What kind of work is worth trying Code Mode on in Claude Code?**

Pick tasks that take many related tool calls. Code Mode is an experimental, off-by-default Claude Code feature in which Claude writes JavaScript that makes several tool calls in one step, so work with many connected calls suits it. Three kinds of task are good candidates:

* A change that repeats across many files
* A search whose results need filtering before Claude reads them
* Several independent commands that can run at the same time

These match what one piece of code can do: run commands in parallel, pass one result to the next call, and return only the output Claude needs.